A release reviewer notices that, after a pull request, Terraform would replace a resource that the previous build of the provider updated in place. Nothing fails outright, so he wonders whether the automated compatibility check counts this as a problem.

It does. `tfcompat`, the breaking-change tool in Anthropic's terraform-provider-anthropic repository, compares a provider built from checkout OLD with one built from checkout NEW. It ranks the outcomes of a workspace from worst to best:

```
error > replace > update > no-op
```

A finding is a workspace where NEW's outcome ranks worse than OLD's. A move from update to replace qualifies, and so does a move from no-op to update. There is a second way to produce a finding: the two plans differ in a value that was known in OLD's plan. That condition concerns only values that OLD's plan already knew.